**Prompt review: a thin account brief request, revised for Claude Cowork**

A sales rep asked for feedback on this prompt, written for Claude Cowork:

```
Tell me about Northwind.
```

**No structure.** The request names no sections, so a generic company profile is the likely result. Listing the parts of the page up front gives Claude the layout of the brief.

**No time window.** Nothing here favors recent material. A phrase like "in the last quarter" pushes the research toward new filings, hires and news, and call openers can then rest on a live trigger instead of evergreen facts.

**No sources.** When an internal system such as Salesforce is named together with public sources such as the 10-K filing and LinkedIn, the brief starts from where the rep left off with the account. Public signals are layered on top of that history.

The revised prompt fixes all three points and says where the file goes:

```
Build a one-page account brief on Northwind. Pull from Salesforce, recent news, the 10-K, their exec LinkedIn posts, and our last call notes. Cover what they do, what's changed in the last quarter, where we fit, and three openers for the first call. Save it to the account folder.
```

**Two optional additions.** If the rep has a brief they like, it can go into the working folder (the folder on their machine that Claude has been pointed at), and Claude will match its structure and voice. Appending "flag anything you're not confident about" tells the rep which parts of the draft to check first.